Reservations are covered by two tools in a Claude marketplace plugin, one named for basic information and one for details, while zone operations have a single tool:

```
get_reservation_basic_info
get_reservation_details
get_zone_operation
```

These three are part of the Google Compute Engine plugin, described on its marketplace page as an MCP server for Google Compute Engine.